**Q: How can I tell early on whether having Claude write our specs is any faster than the old way?**

Use the leading indicator that Claude Academy's AI-native SDLC playbook defines for its requirements and design play. Measure the elapsed time between two Git timestamps for the same change: the commit of `intent.md`, which records what was asked for, and the commit of `spec.md`, the requirements and design spec that Claude produces from it.

Then compare that duration with your old requirements-plus-design cycle, in which analysts formalized the idea and designers turned it into a design. The baseline covers both of those phases, since a single Claude session now replaces the two.